Two services at a moving company talk to the same Claude Managed Agents (beta) agent from Python: a quick internal estimator and a customer booking app. A developer wrote one shared start-up helper for both and cannot decide when it should send the customer's request.

No single order serves both, because the two custom tool loops have opposite rules for the `user.message` event, which carries the user's request.

- The simple streaming loop, which the estimator uses, needs the stream open first. Call `client.beta.sessions.events.stream(session.id)`, and send the `user.message` afterward.
- The reference loop, which the booking app uses because it can reconnect and restart, needs the `user.message` sent first. It reads the session's history on startup and ends at once if the last turn there is over.

He splits the helper in two, one version for each loop.